**Claude Cowork: outbound traffic in remote sessions**

Claude Cowork runs the agent loop of its remote sessions in an isolated, temporary sandbox on Anthropic-managed infrastructure. According to Anthropic's CISO guide to agentic AI, written by Deputy CISO Jason Clinton, all traffic leaving that sandbox passes through a mandatory proxy, which the sandbox cannot reconfigure or bypass. Only destinations on the allowlist can be reached. This arrangement is known as egress allowlisting, and the guide states that the same feature is also part of Claude Managed Agents.